**Getting Claude's help with what appears on a physical iPad or iPhone**

Suppose you need to check a layout on real hardware. Launch the app on that iPhone or iPad from Xcode on your own, look at the result, and report it to Claude in words or with an attached screenshot. This manual route is needed because Claude in Claude Code Desktop drives only simulated devices, through the iOS Simulator pane, a public beta feature on macOS that doesn't extend to physical devices.